**Q: Did Anthropic ever ship a way to run Claude on premises? I remember hearing something late in 2026.**

Yes. On Dec 2, 2026, Anthropic announced that Claude via AWS AI Factories is now available. The offering lets enterprises run Claude in their own data center, and the result is that the inputs sent to the model and the outputs it returns stay on premises. One condition was part of the announcement from the start: the enterprise has to be in an approved geography. Anthropic's changelog entry for Claude via AWS AI Factories lists it under the Engineering department and the API account type.